# Which List Users query parameter fits the job?

`GET /v1/organizations/users`, the Claude API's List Users endpoint, takes five query parameters: `after_id`, `before_id`, `email`, `limit` and `roles[]`. All five are optional. Two of them filter the membership, and the remaining three control paging.

**You know the person's address.** Use `email`. It takes a string in email format and filters the list by user email, which makes it the way to look up a particular member.

**You want everyone who holds a certain role.** Use `roles[]`. A member is returned when their `role` equals a value you supplied.

**You want several roles in one list.** Repeat `roles[]`. The values are OR'ed together, so `roles[]=admin&roles[]=billing` matches members who are admins as well as members who hold the billing role.

**You are unsure which role names to send.** The answer depends on the type of organization:

| Organization type | Values that `roles[]` accepts |
|---|---|
| Console and API organizations | `user`, `developer`, `billing`, `admin`, `claude_code_user` |
| Claude Enterprise organizations | `user`, `owner`, `primary_owner`, `membership_admin`, `managed` |

Only `user` is on both lists. The `admin` and `billing` example above therefore suits a Console or API organization, while a Claude Enterprise organization might combine `owner` and `primary_owner`.

**You need more results than one response holds.** This is a paging question, and the parameters for it are `limit`, `after_id` and `before_id`.